The intake interview of the corporate-legal `matter-workspace` skill, part of Anthropic's claude-for-legal repository, offers set choices for two questions. The typical matter types for corporate-legal are M&A buy-side, M&A sell-side, financing, board matter, entity reorg, integration project and other. The confidentiality level is standard, heightened or clean-team, and choosing heightened prompts extra care in cross-matter settings.